`messages[0] (user) content[j] changed at char N` is how the `prefix_diff.py` script shows `first_message_rewritten` (kind `blocks_modified` or `blocks_removed`, often with `system` in `sections`), a Claude API break that stops replayed thinking from verifying. Causes include reassigning `messages[0]` after creation, rendering an environment, instruction or session-date header into it per request, and moving text out of a running conversation's opening message. Freeze that context and append later changes as a message describing the delta. The exception is a file or stored memory the user wouldn't expect Claude to trust, which goes only in a `tool_result` block.